Marking a project as deleted on the strength of a 404 alone can be a mistake with the Claude Compliance API. A nonexistent or deleted ID does cause that status, but so can a live project, since not all projects in the new projects experience are returned by the API. On requests for a project's details, its attachments, or its collaborators, the error has type `not_found_error` and reads `No project is found with the provided id.`